**Per seat, per workspace, or per account? Granularity for Claude API user profiles, please.**

Per end customer. A company gets a single user profile, and its ID goes on every request you make for anyone at that company, however many people work there.

Don't create one for a workspace. A user profile belongs to your whole organization, so the same ID works on requests through any workspace in that organization.

One exception applies: the ID doesn't work that way in a workspace that has a different user profile attached. You can't replace or remove that attachment.